Buffering a few tokens before each render is worth considering whenever a web UI displays streamed Claude API text. The stream sends a `content_block_delta` event, an incremental content update, for each token or chunk. Rendering on every one of them can produce excessive updates to the DOM, the browser's model of the page. With a small buffer, the UI collects several tokens and draws them together, so the DOM changes less often.